**The in-use CA list: who is counted**

The in-use list records the certificate authority (CA) fingerprint of every install of a Claude Enterprise MCP tunnel before any CA is revoked. Stopped installs are counted, and so are installs that share a cluster or host. On Helm, print each fingerprint with that install's own name and cluster context. On Docker Compose, print it from that install's own deployment directory. An added Docker Compose host uses the CA of its first host. This applies to research preview tunnels only on release 3.0.0 or later.